**Troubleshooting: the vault check for Claude CMEK shows unexpected values**

Before creating a customer-managed encryption key (CMEK) for Claude Platform or Claude Enterprise, inspect the Azure Key Vault from the Azure CLI or Cloud Shell:

```bash
az keyvault show --name <your-vault-name> \
  --query "{sku:properties.sku.name, rbac:properties.enableRbacAuthorization, purge:properties.enablePurgeProtection, pub:properties.publicNetworkAccess, net:properties.networkAcls.defaultAction, ipRules:properties.networkAcls.ipRules, uri:properties.vaultUri, tenantId:properties.tenantId}"
```

**`sku` is `"standard"`.** Such a vault supports only software-protected RSA keys (`RSA`, 3072-bit or larger). The strongly recommended 256-bit AES key (`oct-HSM`) needs `"premium"`, and so does `RSA-HSM`.

**`rbac` is not `true`.** RBAC authorization must be enabled on the vault.

**`purge` is `false` or `null`.** Turn on purge protection before going further. The change is permanent: purge protection can't be turned off again.

**`pub` is anything but `"Enabled"`.** Public network access is required, as private endpoints aren't supported.

**`net` is `"Deny"`.** That value is acceptable only when `ipRules` contains Anthropic's outbound IP addresses; the other accepted value is `"Allow"`. Under `"Deny"`, your own `az keyvault key` commands also have to run from an address that the vault allows.

**Latency is a concern.** Vaults in `northcentralus` or `eastus2` give the lowest latency.

**No record of Anthropic's key operations appears.** The query above doesn't cover logging. Check separately that the vault has a diagnostic setting for the `AuditEvent` log category, because without one those operations leave no audit trail.

Once the values are right, copy `uri` (the vault URI) and `tenantId` from the same output for the person who adds the key in Claude.